Before a coworking operator verifies another email domain, its developer wants a config file naming which login and account-closure events depend on that step. The first draft lumps every kind of login together.

The Activity Feed of Claude's Compliance API draws a narrower line. Some activities belong to a member's account, carry a `null` `organization_id`, and are recorded only for members on a domain the parent organization has verified. Among logins, logouts and closures, these types qualify:

* `magic_link_login_succeeded`, a sign-in by email link
* `social_login_succeeded`, a sign-in by social login
* `user_logged_out`, a sign-out
* `account_deleted`, an account deletion

Single sign-on events, the `sso_login_*` types, are not account-level activities and should come out of the file. To read the four listed types as originals, the operator's script needs a key for the parent organization.